# Briefing: what the sample `code-standards` skill asks of reviewed code

**Subject.** The skill is part of `code-quality`, a made-up Claude Code plugin used as the standard example in the plugin-structure skill of the plugin-dev plugin, in the repository anthropics/claude-plugins-official. Its rules are sample content for that example.

**Identity and purpose.** The YAML frontmatter (the metadata block at the top of `skills/code-standards/SKILL.md`) holds three fields: `name: Code Standards`, `version: 1.0.0` and a `description`. The description opens with the sentence "This skill should be used when reviewing code, enforcing style guidelines, checking naming conventions, or ensuring code quality standards."

**Documentation.** The skill sets requirements at two levels. A function needs a description of its purpose, descriptions of its parameters with types, and a description of its return value with type. Example usage is required for public functions. A module needs four things: its purpose, an overview of its public API, usage examples and its dependencies.

**Error handling.** Five practices are marked as required. Errors are never swallowed silently, and they are always logged with context. Code uses specific error types, its error messages are actionable, and resources are cleaned up in finally blocks.

**Security.** The skill lists another five practices:

- Validate all external input.
- Sanitize data before output.
- Use parameterized queries.
- Never log sensitive information.
- Keep dependencies updated.

**Overlap.** Logging falls under two lists at once. The error-handling rules call for context in every error log, while the security rules keep sensitive information out of it.